**Before I switch on full inventory saving in TRES Finance: it wipes the asset's current cost basis records and recalculates on its own, right?**

That's right. The tres-cost-basis skill, part of the TRES Finance plugin for Claude Code, states that calling the mutation `setFullCostBasisInventoryConfiguration` deletes existing cost basis records for the affected asset and triggers a recalculation automatically. The mutation toggles full inventory saving for a specific transaction, for cases where the complete inventory queue needs to be visible, since TRES trims old inventory lots by default to reduce storage. Note the scope: although you pass a `subTransactionId`, the records deleted are those of the affected asset. The skill tells Claude to confirm with the user before executing any mutation, and this is one.